# Worked example: stopping a slow task and starting another (Python Agent SDK)

This program asks Claude Code to count slowly, cancels the job after two seconds, and then asks for something else. It uses `ClaudeSDKClient`, the Python Agent SDK class that supports interrupts, which the standalone `query()` function does not.

```python
import asyncio
from claude_agent_sdk import ClaudeSDKClient, ClaudeAgentOptions, ResultMessage


async def main():
    options = ClaudeAgentOptions(allowed_tools=["Bash"], permission_mode="acceptEdits")

    async with ClaudeSDKClient(options=options) as client:
        await client.query("Count from 1 to 100 slowly, using the bash sleep command")
        await asyncio.sleep(2)
        await client.interrupt()

        async for message in client.receive_response():
            if isinstance(message, ResultMessage):
                print(f"Interrupted task: terminal_reason={message.terminal_reason!r}")

        await client.query("Just say hello instead")

        async for message in client.receive_response():
            if isinstance(message, ResultMessage) and message.subtype == "success":
                print(f"New result: {message.result}")


asyncio.run(main())
```

**Setup.** The `ClaudeAgentOptions` object lists `Bash` in `allowed_tools` and sets `permission_mode` to `"acceptEdits"`. Passing it as `options=options` configures the client, and `async with` takes care of the connection for the whole block.

**Stopping.** After the first `query()` call starts the counting task, the program sleeps and then awaits `client.interrupt()`.

**Draining.** The first `receive_response()` loop comes before any new request. It consumes what the counting task left in the stream, ending with that task's `ResultMessage`, the message that closes a response. Its `terminal_reason` prints as `'aborted_streaming'` or `'aborted_tools'`, the values that mark an interrupted turn.

**Continuing.** Only once the old messages are consumed does the program send "Just say hello instead". The second loop watches for a `ResultMessage` with `subtype == "success"` and prints `message.result`, which holds the final answer to the new request.